The `gaps` skill in the Regulatory Legal plugin for Claude is the open gaps tracker: it shows what has been flagged and not yet closed. Its command is `/regulatory-legal:gaps`. A user closes a gap with `--close GAP-ID` and risk-accepts a gap with the `--accept` flag. The skill is meant for requests such as "what gaps are open", "gap tracker" or "remediation status".